One request can separate an expensive change from a cheap one in a long cached Claude API conversation. The request that sets off a compaction carries the entire history, so invalidating the cache there rewrites all of it; Anthropic measured that, on an earlier model, as almost as costly as a mid-session change. The request right after cost the least. That position is a natural break. For system prompt or `tools` edits on models running the prefix check, use `messages` instead where supported, since a 400 error is possible even there.